The Zoho Projects plugin for Claude manages tasks with five MCP (Model Context Protocol) tools, which Claude calls to act on Zoho Projects data:

- `getTasksByPortal`
- `getTasksByProject`
- `getTaskDetails`
- `createTask`
- `updateTask`

The first two retrieve tasks by portal or by project, the third retrieves a task's details, and the last two create and update tasks. Task lists are handled by a separate group of six tools in the same plugin.